Grepping for model names and keeping notes in a spreadsheet is how a solo developer has been sizing up a Claude Sonnet 5.6 upgrade for a moving-company estimate tool. The spreadsheet keeps growing, and the developer still isn't sure which Messages API calls will fail.

Claude can do that survey through the `/claude-api` command. To get a list of what would break while leaving every file as it is, run:

```text
/claude-api list what breaks moving to claude-sonnet-5-6. Don’t edit code.
```

The closing sentence of that prompt makes it a preview. Once the developer has read the list and is ready for changes, a second prompt has Claude migrate the existing project:

```text
/claude-api migrate this project to claude-sonnet-5-6
```

Both prompts name the target with `claude-sonnet-5-6`, the Claude API ID for Claude Sonnet 5.6.